Priya, a data engineer, wrote a small helper for her team and put it in a folder called `anthropic-skills`, since it collected tips about Anthropic's tools. When she started Claude Code, the helper was missing and a message at startup pointed at that folder.

The name is the cause. Claude Code sets aside `anthropic-skills`, along with every name that begins with `anthropic-skills:`, for skills synced from a claude.ai account, meaning skills that Claude Code downloads from that account. Outside a plugin, a skill, a custom command, or a saved workflow that takes one of those names won't load at all.

Priya should rename the item to something outside the reserved pattern, such as `team-tips`. The startup notice names the first item to rename or edit, so if she has more than one conflicting name, she should check her other skills, commands, and workflows too.